**Can I give Claude read-only access to a shared folder in our 3P Claude Desktop deployment? Does that stop every kind of write?**

You can set read-only access, but it did not cover everything at release. Claude Desktop v1.26832.0 (2026-08-06) added a `mode` to each `allowedWorkspaceFolders` entry in third-party (3P) deployments. Setting `mode` to `ro` lets Claude read and search the folder without changing it. In Cowork, writes are blocked, and Claude is directed to put modified copies in the session outputs folder.

The Code tab was the exception. There `ro` covered only Claude's file tools, while Bash in the Code tab and SSH sessions did not yet enforce it. Entries without `mode` stay read-write, so existing configurations were unchanged.